# Troubleshooting an MCP Registry aggregator

These entries apply to aggregators, services that copy server metadata from the Model Context Protocol (MCP) Registry REST API at `https://registry.modelcontextprotocol.io`. The registry is in preview, so breaking changes or data resets are possible before general availability.

## Requests for one server fail while the full list works

`GET /v0.1/servers` lists all servers and takes no path parameters. The other two endpoints do: `GET /v0.1/servers/{serverName}/versions` lists a server's versions, and `GET /v0.1/servers/{serverName}/versions/{version}` gets one version, with the special value `latest` standing for the latest one. Path parameters such as `serverName` and `version` must be URL-encoded. Check whether a slash in the name was sent raw; `io.modelcontextprotocol/everything` has to become `io.modelcontextprotocol%2Feverything`:

```bash
curl "https://registry.modelcontextprotocol.io/v0.1/servers/io.modelcontextprotocol%2Feverything/versions/latest"
```

## A stored server shows an outdated status

Look for code that writes a record once and never touches it again. Server metadata is generally immutable, but `status` is the exception and may be updated to values such as `"deprecated"` or `"deleted"`. Aggregators are advised to keep this field current in their copy.

## Deleted servers arrive in incremental results

This is expected. A sync that uses the `updated_since` query parameter includes deleted servers, and the aggregator should apply those status changes locally rather than skip them.

## Spam or malware entries remain in the index

Compare them against the registry's current status. `"deleted"` typically means that a server violated the registry's permissive moderation policy, which suggests that it might be spam, malware or illegal. An aggregator may prefer to remove such servers from its index.